**From Slack's workspace ID to the ID that Claude Tag needs**

You may know a workspace only by Slack's own ID, such as `T01ABCD2EFG`. Anthropic's Terraform provider (Claude Tag beta, Claude Enterprise only) can look the workspace up from that value:

```hcl
data "anthropic_beta_claude_tag_slack_workspace" "main" {
  find_one_by = {
    slack_workspace_id = "T01ABCD2EFG"
  }
}
```

Inside the `anthropic_beta_claude_tag_slack_workspace` resource block, reference the result:

```hcl
id = data.anthropic_beta_claude_tag_slack_workspace.main.id
```

What the data source hands to the resource is Claude Tag's identifier for the workspace, the `slws_` ID.